**Q: If `claude mcp add` prints a success message, the server is definitely saved, isn't it? A teammate on an older Claude Code version swears his vanished anyway.**

Your teammate may be right. Before Claude Code v2.1.283, `claude mcp add`, `claude mcp add-json`, and `claude mcp remove` reported success even when the change never reached `~/.claude.json`. On those versions, a success message didn't prove that an MCP server was added or removed.

From v2.1.283, a write that doesn't land produces an error saying the server `was not saved to` or `was not removed from` the file. Possible causes are another Claude Code process holding the file locked, a read-only file, or sandbox protection.